Shallow answers, and routine requests that cost too much or take too long, call for opposite moves on the same Claude API control. That control is effort, which governs both Claude's readiness to reason before it answers and the depth of the reasoning: turn it up for the first problem and down for the second. If the need is limited to a single hard or routine turn, steer Claude's thinking through the prompt.